**I'm new to this, and I assumed the Seismic connector simply opens up everything in Seismic to Claude. Is that how it works?**

That isn't how it is described. According to its listing in the Claude marketplace, the Seismic MCP Connector for Claude provides "secure authentication and scoped access to Seismic." Scoped access means access that is limited to a defined range, as opposed to being open-ended.

The listing ties those two features to a purpose. It says that they enable Claude "to generate accurate, context-aware responses grounded in approved content and tools." In other words, the claim is that Claude's answers rest on material and tools that have been approved. These statements are the marketplace listing's own description of the connector, which connects Claude to Seismic MCP for generative search.